Ravi is writing a plugin that lives inside a larger repository called `my-marketplace`. He wants to try it in Claude Code straight from its folder and isn't sure which directory level to hand over.

The `--plugin-dir` flag loads a plugin from a directory, and it takes the plugin's root. That is the directory containing `.claude-plugin/plugin.json` and the component directories such as `skills/`. For Ravi's layout, the command is:

```shell
claude --plugin-dir ./my-marketplace/plugins/my-plugin
```

To confirm the load, he types `/plugin` in the session and opens the **Installed** tab, where the plugin's details pane lists its components.

He should not pass the marketplace root, `./my-marketplace`. Claude Code doesn't read `marketplace.json` through this flag, so the plugins under `plugins/` wouldn't load and no error would appear.